**Field reference: the four shapes in a client-side tool exchange (Claude Messages API, Python SDK)**

Client-side tool use means that Claude requests a tool and the application runs it. Four data shapes carry that exchange in Anthropic's insurance chatbot example.

**1. Tool definition, written by the developer.** This object holds a `name`, a `description` and an `input_schema`. Within the schema, `"type"` is `"object"`, `properties` assigns every parameter a `type` (for example `"string"` or `"integer"`) plus a `description`, and `required` lists parameter names.

**2. Request, sent by the application.** The definitions travel in `tools`, and the prompt describing the assistant's identity travels in `system`:

```python
response = client.messages.create(
    model="claude-opus-5-6",
    system=IDENTITY,      # identity prompt string
    max_tokens=2048,
    messages=messages,
    tools=TOOLS,          # list of tool definitions
)
```

**3. `tool_use` block, found in the response.** The example looks at the final content block and treats `response.content[-1].type == "tool_use"` as a tool call. Three attributes are read from the block:

| Attribute | Meaning |
|---|---|
| `name` | the tool to run |
| `input` | the arguments Claude specified |
| `id` | the identifier of this call |

**4. `tool_result` block, sent back by the application.** It goes inside a message whose role is `user`, and Claude's own response is added to the history ahead of it:

```python
tool_use = response.content[-1]
messages.append({"role": "assistant", "content": response.content})
messages.append({
    "role": "user",
    "content": [{
        "type": "tool_result",
        "tool_use_id": tool_use.id,
        "content": f"{result}",
    }],
})
```

Here `result` is the output of the application's own implementation, converted to a string. One value changes its key between shapes 3 and 4: the `id` on the `tool_use` block is supplied as `tool_use_id` on the `tool_result` block.